A podcast producer browsing claude.com finds `YSC` and `VISITOR_INFO1_LIVE` in his browser data. He does not recognize the names and expects them to sit in an optional category.

They are YouTube cookies, and Anthropic lists them as Necessary cookies, the category that provides basic functionality of its Services and cannot be refused. Seven YouTube cookies are listed for .anthropic.com and .claude.com:

- 6 months: `__Secure-ROLLOUT_TOKEN` (functionality), `__Secure-YNID` (support preferences), `VISITOR_INFO1_LIVE` (security advertising) and `VISITOR_PRIVACY_METADATA` (functionality)
- 13 months: `__Secure-YEC` and `__Secure-YENID` (both security)
- Session: `YSC` (security)

Of the two that he spotted, `YSC` lasts only for the session, while `VISITOR_INFO1_LIVE` lasts 6 months. Anthropic's cookie tables in its Privacy Center may be updated from time to time.